Zoom MCP (Model Context Protocol) uses its own granular OAuth scopes, and according to the Zoom plugin's `zoom-mcp` skill this set is not the same as the older broad REST scopes. The skill lists seven key scopes for the main Zoom MCP server:

- `ai_companion:read:search`
- `meeting:read:search`
- `meeting:read:assets`
- `cloud_recording:read:list_user_recordings`
- `cloud_recording:read:content`
- `docs:write:import`
- `docs:read:export`